A substitute teacher copies a standard's label from an old handout and asks for a lesson built on it. The lookup by that label comes back empty.

The `k12-lesson-plan-creation` skill in anthropics/k12-teacher-skills plans for this case. It finds standards with `find_standard_statement`, a Learning Commons Knowledge Graph tool, and says that an empty code search probably means the code's format doesn't match the format used in the graph. The skill has Claude fall back to keyword search:

```
find_standard_statement(keywords=["<word or phrase>", "<word or phrase>", …], academicSubject="<subject>")
```

Keyword results arrive with real `code` values, and these reveal the correct format. Claude can then retry the code search in that format. The retries are limited, because the skill caps the lookup at 3 calls to `find_standard_statement` in total.